**Study note: two assessments behind Cresta Conductor**

Cresta, the customer experience company that built the agent builder Conductor on the Claude Agent SDK, applied two different assessments. One examined the SDK, and the other examines Conductor itself.

The first was a review of the foundation. Cresta's team judged the Claude Agent SDK by the work Conductor needed to perform: multi-step tasks, substantial context, and repeated tool use. Five areas were covered across the implementation, namely data privacy, tenant architecture, organization-level key distribution, controls, and observability.

The second is recurring and asks how well Conductor builds agents. Cresta gives it a set of build tasks, in which it must build a new agent, write a test case for one, change an existing agent, and perform root cause analysis. Completion alone does not settle the score. Under *outcome*, the team checks whether the requested, usable artifact was produced. Under *execution path*, it checks whether the appropriate tools and required context were used. *Quality* compares the result with a curated reference, and *resource use* records how much time and model usage the task took.

These build tasks also act as a safety net. Cresta reruns them whenever a new Claude model is launched or the Conductor framework is updated. The tasks and the scoring stay the same from run to run, and the team uses the results to identify what got better and what still needs work before anyone commits to the change.